A developer opens her first pull request against the Anthropic Terraform provider, which manages an Anthropic organization and Claude Managed Agents resources as code. She expects comments on naming and tests, and wonders why the review opens with questions about people who set things up long ago.

The order is deliberate. REVIEW.md in the anthropics/terraform-provider-anthropic repository has every pull request reviewed for breaking changes first and for everything else second. It calls compatibility the thing the repository can least afford to get wrong. The reason it gives is how the provider gets used: people apply configurations and state that they wrote months ago, they do it unattended, and they gate the run on this command:

```
terraform plan -detailed-exitcode
```

Her naming and tests fall under "everything else" and come after the reviewer has checked whether existing users end up worse off.